**Q: People keep saying "environment" and "interface" when they talk about Claude Code. Aren't those the same thing?**

They describe two separate things. In Claude Code, an execution environment is the machine on which Claude edits files and runs commands. An interface is the place where you send Claude your prompts and see the work it does, such as the terminal or the desktop app.

The two don't have to be the same place. In an SSH session, for example, the interface is the desktop app, while the execution environment is a remote machine that you can log in to. To keep them apart, ask two questions: "Where do I type?" identifies the interface, and "Where does the code run?" identifies the execution environment.